An engineer runs an unattended nightly job that uses Claude Code through her company's cloud provider. Now and then a server error cuts a response off partway, and she has been thinking about wrapping the job in her own retry loop.

If the provider is Vertex or Foundry, updating may address this first. Claude Code 2.1.339 (December 7, 2026) improved recovery on those two platforms when a server error cuts off a response. Runs started with `claude -p`, and subagents too, began waiting between retries and retrying up to the retry limit.

Her job uses `claude -p`, so it is covered on version 2.1.339 or later, which she can confirm with `claude --version`. The retries end at the retry limit, so an error that lasts beyond it can still cut the run short. The improvement named only Vertex and Foundry.